**Saying which plugin to install, and from where**

After registering a Claude Code marketplace (a catalog of plugins defined in `marketplace.json`), you tell Claude Code both the plugin you want and the catalog it comes from. Take the entry's `name`, add `@`, and finish with the marketplace's `name`:

```bash
claude plugin install my-first-plugin@my-marketplace
```

A successful run in a terminal shows `✔ Installed plugin: my-first-plugin@my-marketplace (scope: user)`. The combined string `my-first-plugin@my-marketplace` is known as the plugin's install id.